Reconciling supplier catalogs is the next job for a hardware wholesaler's automation team, which would like Anthropic to host the long-running agent. The company already has a Claude workspace with its own storage and zero retention, so the developer assumes that the agent inherits both.

The hosted service is Claude Managed Agents, and the workspace uses Enterprise Frontier Safeguards (EFS), which is in beta. EFS support for Claude Managed Agents is partial in two ways. Sessions can run in only some workspaces that use EFS, so the developer first checks whether this workspace is among them. Sessions also aren't eligible for Zero Data Retention (ZDR). Anthropic stores each session's data, including its prompts and responses, and EFS doesn't cover that data. A session that runs successfully in the EFS workspace is still outside EFS coverage.